**Q: My mental model: each `cache_control` marker protects its own block, so more markers means more caching on the Claude API. Right?**

That model is off. A marker is a breakpoint, and its cache key comes from the exact bytes of the whole rendered prompt up to that point, not from its block alone. If something volatile appears early, such as a per-request UUID, every breakpoint after it is invalidated together, however many you added.

Ordering is what does the work. Put content that never changes first, per-session content next, and per-turn content last, and drop per-request values or move them to the very end. With that order, most Claude prompt caching works for free. With the wrong order, no number of markers will help.